# Two loops and one checkpoint: the shape of a streaming tool runner

The Claude API's TypeScript SDK includes a tool runner, `client.beta.messages.toolRunner` (a beta API), which sends requests, executes the tools Claude calls and continues the conversation. With `stream: true`, code that consumes it has two nested loops, and each has its own job.

```typescript
for await (const messageStream of runner) {
  for await (const event of messageStream) {
    if (event.type !== "content_block_delta") continue;
    if (event.delta.type === "text_delta") {
      process.stdout.write(event.delta.text);
    } else if (event.delta.type === "input_json_delta") {
      process.stdout.write(event.delta.partial_json);
    }
  }
  const message = await messageStream.finalMessage();
  // checkpoint: inspect message.stop_reason here
}
```

The inner loop sees the events of a single runner iteration. Its `content_block_delta` events carry either answer text (`text_delta`, read from `event.delta.text`) or pieces of a tool's arguments (`input_json_delta`, read from `event.delta.partial_json`), and both can go straight to standard output.

The outer loop advances once per iteration, and its body holds the checkpoint. Immediately after `finalMessage()` resolves, the whole turn is known but its tools have not yet run. A `break` or `throw` on that line leaves the loop before the runner executes them.

The checkpoint is needed even for a tool built with `betaZodTool`, whose input the runner validates against a Zod schema. Validation checks shape, and an input cut off by `max_tokens` can still have a valid shape. Only `stop_reason` reveals the cut, so every turn containing a `tool_use` block needs that field examined. Releases of `@anthropic-ai/sdk` before 0.121.0 run such a turn's tools anyway unless the code stops the loop itself.